# One request, two modes: what the response code can assume

Consider a Python SDK call to Claude Sonnet 4.6 that once passed `thinking={"type": "enabled", "budget_tokens": 10000}`. That setting is extended thinking, which is deprecated on this model. Rewritten for adaptive thinking, the call and its parsing look like this:

```python
client = anthropic.Anthropic()
prompt = "Which of these two delivery routes is shorter, and why?"

response = client.messages.create(
    model="claude-sonnet-4-6",
    max_tokens=16000,
    thinking={"type": "adaptive"},
    output_config={"effort": "high"},
    messages=[{"role": "user", "content": prompt}],
)

for block in response.content:
    if block.type == "text":
        print(block.text)
```

The `thinking` argument now holds only the type. Depth has moved to a separate argument, `output_config`, which carries `effort`.

The shape of a turn differs as well. In extended thinking, Claude thinks at the start of each assistant turn, and the final assistant turn has to begin with a thinking block. In adaptive thinking, Claude thinks when the request calls for it, and any block can open the final assistant turn.

That difference explains the loop. Code that treats the first block as thinking and the second as the answer relies on thinking being present in every response. Checking `block.type` removes the assumption and handles responses with or without a thinking block.

Forced tool use follows different rules in the two modes too. Extended thinking returns an error for it. With adaptive thinking the result depends on the model, so code should not assume the same outcome across models.